A QA engineer, Lamar, is building a mock Model Context Protocol (MCP) server so that his team can test an autocomplete dropdown offline. He needs a realistic canned reply for the case where exactly one suggestion matches.

The dropdown sends `completion/complete`, the MCP request for completion options. A successful reply under schema version 2026-07-28, of type `CompleteResultResponse`, looks like this:

```json
{
  "jsonrpc": "2.0",
  "id": "completion-example",
  "result": {
    "resultType": "complete",
    "completion": {
      "values": ["flask"],
      "total": 1,
      "hasMore": false
    }
  }
}
```

`values` lists the suggestions, up to 100 items. The optional `total` is the number of options available, which can exceed the number actually sent. The optional `hasMore` indicates whether further options exist beyond this response, and here none do. Lamar keeps `resultType`, since servers on this protocol version must include it.